New hires at a design agency keep asking which model to pick when they open the Code tab in Claude Desktop. The onboarding checklist names one, but people skip that line, so the agency's administrator wants new sessions to open on the preferred choice.

The `model` key in Claude Code managed settings sets a starting model ID for new local sessions in Claude Desktop, meaning sessions that run on the user's own computer. On a Team or Enterprise plan, she sets it in the organization's managed settings file or pushes it remotely through the admin console.

The `env` key is not an alternative. In Desktop's local, SSH, WSL and Cowork sessions, `env` in managed settings can't choose the session's model. Restricting models is a separate job, handled by settings such as `availableModels`.